A tax-preparation startup has two agents that each consult a second model, and both need that second model swapped. One engineer wants a helper that always sends just the changed field. That shortcut suits only one of the agents.

In Claude Managed Agents (beta), the consulted model is the advisor. How to change its model depends on the type of the `multiagent` block in the retrieved agent:

- For `multiagent_20261001`, the update needs only the block's `type` and its `advisor` setting. The block's other settings stay as they were.
- For `coordinator`, the update must contain the entire block as retrieved, with the advisor's new model in it. Any omitted setting falls back to its default.

The helper should therefore retrieve the agent, read the block's type, and branch. A partial block sent to the `coordinator` agent would reset whatever it omits.